**Two layers of repository access in Claude Tag: the GitHub installation and the Bundle entry**

A repository entry in a Claude Tag Bundle is a short string, but its meaning depends on a GitHub App installation underneath it. This passage covers the Claude Tag API, which is in beta for Claude Enterprise organizations only.

*The lower layer is the connection.* A GitHub organization on github.com counts as connected when two things are true: Claude's GitHub App is installed there, and the organization is connected in claude.ai. For a GitHub Enterprise host, the host has to be set up in claude.ai, and the organization has to have that host's GitHub App installed. Personal accounts never qualify, and neither does an installation that is suspended. Whichever host is involved, the App's reach equals the set of repositories that its installation covers.

*The upper layer is the entry.* The write access list, `repositories` (spelled `Repositories` in C# and Go), accepts `owner/repo` and `owner/*` for github.com, plus `host/owner/repo` and `host/owner/*` for GitHub Enterprise. Here `owner` means a GitHub organization. The `host` segment is reserved for Enterprise hosts, so `github.com` is never written there.

*Wildcards show how the layers meet.* Imagine an organization `northwind` with 60 repositories and an installation that covers 12 of them. The entry `northwind/*` names those 12, since it stands for what the App reaches and not for everything the organization owns. If the installation later covers a thirteenth repository, the same entry includes it with no change to the Bundle. A `host/owner/*` entry follows the same logic on its Enterprise host. Only the write access list takes wildcard entries.